**`fdis_`, `svac_`, `wrkspc_`: three prefixed IDs in the GCP federation rule for Claude. Which field takes which, and what scope and lifetime does the sample use?**

In Anthropic's example Workload Identity Federation rule for Google Cloud, named `gcp-inference-worker`, `issuer_id` takes the `fdis_...` ID of the federation issuer. The `svac_...` ID is the Anthropic service account and sits inside `target`. The `wrkspc_...` ID goes in `workspace_id`. The example sets `oauth_scope` to `workspace:developer` and `token_lifetime_seconds` to 600.

```json
{
  "name": "gcp-inference-worker",
  "issuer_id": "fdis_...",
  "match": {
    "audience": "https://api.anthropic.com",
    "claims": {
      "sub": "104892101234567890123",
      "email": "inference-worker@my-project.iam.gserviceaccount.com"
    }
  },
  "target": {
    "type": "service_account",
    "service_account_id": "svac_..."
  },
  "workspace_id": "wrkspc_...",
  "oauth_scope": "workspace:developer",
  "token_lifetime_seconds": 600
}
```

The Google service account appears only under `match.claims`.